With many households to look after, one advisor keeps forgetting the personal news that clients mention in passing, such as a job change or a birth. When a prep document reminds him, he also wants to know where each reminder came from.

The `/pre-meeting` skill in Anthropic's Claude for Financial Advisors plugin has a section for this called Relationship Signals. According to the plugin's fictional Miller demo, on a real client these signals are sourced from meeting notes (Zocks) and from notes fields in the CRM, the firm's client relationship system, and each signal is cited.

In the sample, Casey's remark that her firm may offer early-retirement packages carries "(per meeting notes, 6/11)". The new grandchild and the question about 529s carry "(per CRM notes)". The citations tell him which record to check.